**Troubleshooting: reasoning disappears after a Claude API conversation is routed to another model**

*Symptom.* A harness that uses preserved thinking, replaying earlier `thinking` blocks on each request, sends a turn to a fallback model. The request succeeds, but the earlier reasoning goes unused, and the reported cause is `model_binding_mismatch`.

*Cause.* Every `thinking` block has a `signature` that records the model that produced it. On replay, the Claude API first runs the model check, which asks whether the current model reads blocks from that producer. Only afterwards does it run the prefix check, which asks whether the conversation before the block is unchanged. `model_binding_mismatch` belongs to the first check. It appears after a downgrade, a route to a cheaper model or a fallback, and it comes with no `pattern` and no header. Your history was not edited, so look at per-turn model selection and router code.

*Fix.* Give every model the same `messages`, omitting `role: "system"` messages only for a model that rejects them. Then make a routing choice: pin the conversation to the model that produced the thinking, or accept that the older model handles its turns without the newer reasoning. Report the outcome as reasoning lost by routing.

*If a pattern shows up as well.* `system_rerendered`, `tool_set_changed` and `tool_schema_changed` point to a real edit that travelled with the switch. Typical sources are a fallback banner added to the system prompt, or a prompt keyed to whichever model answered last, that remains after the switch.

*If the report seems late.* On a downgrade from Claude Fable 5.1, such an edit is not reported on the downgraded turn. It surfaces only on the next Claude Fable 5.1 turn, so inspect what changed at the switch rather than only the request that reported it.